**A stolen laptop at a freight company**

A developer at a freight brokerage maintains an internal helpdesk bot. A dispatcher reports that her laptop and phone were taken from her car, and the bot needs to cut off both devices while she keeps her job and her seat.

For a Claude Enterprise (claude.ai) organization, the Admin API has a beta endpoint for this: `POST /v1/organizations/users/{user_id}/sign_out`. It ends all of the member's sign-in sessions on every browser and device. It also ends every trusted device, meaning a browser, computer, or phone that the person registered as trusted for sensitive actions. The dispatcher must register each device again afterward.

The key needs the `write:members` scope. The Python SDK sends the required header, `anthropic-beta: admin-user-sign-out-2026-10-08`, automatically:

```python
client = anthropic.Anthropic()

user = client.beta.organization.users.sign_out("user_01AbCdEfGhIjKlMnOpQrSt")

print(f"id: {user.id}")
```